A home renovation estimator switches between Claude models through a config file. Its developer maintains a hard-coded list of models that may get a placeholder answer for a slow floor-plan analysis, and the list goes stale whenever someone edits the config.

That placeholder pattern is async tools, launched on the Messages API on December 9, 2026: the application answers a slow tool call with a `tool_result` block whose `status` is `"running"` and sends the result later. The launch included a check that removes the need for a list. On the Claude API, code can read the model's `capabilities.async_tools.supported` value from the Models API and choose the async path only when the model supports it.

If the SDK shows no types for async tools, it is an older release. Getting the types required updating to the latest version of the SDK.